The Gmail integration lets Claude search a user's recent emails, extract details related to an upcoming event and organize the logistics the user is tracking. Setup has two required parts. First, the user enables the Gmail integration in Claude's connectors directory. Second, the user makes sure that it is toggled on in the chat bar. With both done, Claude can search for and collect the relevant information.